Zoom RTMS (Realtime Media Streams) provides video and screen share in the same three formats: H.264, JPG, and PNG. The `zoom-rtms` skill in the partner-built Zoom plugin for Claude lists different use cases for each media type. Video is for recording, AI vision, thumbnails, and active participant selection. Screen share is for content capture and slide extraction.